Did the tool result arrive before or after the interruption? A developer on a chess-club pairing app needs the true sequence, because his own logs come from two processes and disagree.

The Console session viewer for Claude Managed Agents shows it without code. As a Developer or Admin, the only roles allowed in, he goes to **Managed Agents** -> **Sessions**, opens the session, presses `d` for the Inspector side panel, and picks the **Events** tab. It lists raw events in server order, with the JSON for each one, so he can compare both order and contents with his logs.

The tab also has a **Deltas** view for streamed messages. It covers messages that streamed while the page was open, so to study streaming he should have the page open during the run.